A database-migration agent posts status notes to a team channel as it works. Its developer requests summarized thinking from Claude and uses pattern matching to separate "what I'm doing now" notes from the reasoning, but reasoning keeps leaking into the channel.

The matching is unreliable because `display: "summarized"` puts summary text in both reasoning blocks and progress update blocks, with nothing to tell them apart. The Claude Messages API offers a beta value that does the separating. With `"updates"`, reasoning blocks come back empty and only progress update blocks hold summary text:

```json
"thinking": {"type": "adaptive", "display": "updates"}
```

The request needs the beta header `thinking-display-updates-2026-08-18`. The agent can then post any thinking text that it receives. `display` returns a 400 error with types `"disabled"` and `"between_tools"`, and there is no block at all when Claude skips thinking.